The platform group at a board-meeting minutes service has standardized on the global family of Amazon Bedrock inference profiles. A developer starts mapping every model ID by hand on the self-hosted Claude Managed Agents server, one line per model.

A single setting does the work. With `inference.provider` set to `bedrock`, the server's default is to place `us.anthropic.` ahead of each model ID, which yields the name of a cross-region inference profile. `inference.model_id_prefix` replaces that default and selects a different family of profiles:

```yaml
inference:
  provider: bedrock
  region: us-east-1
  model_id_prefix: global.anthropic.
```

The value includes the trailing dot. Agents go on naming Claude API IDs such as `claude-opus-5-6`. The signing identity needs `bedrock:InvokeModel` and `bedrock:InvokeModelWithResponseStream` on the inference profiles now in use, and the servers are restarted after the edit.